**Troubleshooting: a 400 on a customer-billed request that uses code execution**

*Symptom.* Your back end calls the Messages API (`/v1/messages`) on the Claude API and marks the request so that a linked customer pays. The request uses a billable code execution feature, and the API responds with a 400.

*Background.* Linked billing, a beta feature of Claude Platform OAuth, lets your app charge a request to a customer's own Claude organization. The `billing_policy` field tells the API who pays.

*Cause.* Billable code execution features and customer billing can't be combined in one request. The Messages API can bill a customer in general, but it refuses this combination.

*Fix.* Resend the request as one that your organization pays for. Set `bill_to` to `self`, or drop `billing_policy` from the request.

*What to rule out.*

- **The model.** Linked billing is available in beta through the Messages API on all models, so model support for Linked billing isn't the cause.
- **The header.** A request that still includes `billing_policy` needs the `user-profiles-billing-2026-10-01` beta header. Once the field is removed, the request no longer needs that header.

*Why a token count gave no warning about the payer.* With the same beta header, `/v1/messages/count_tokens` accepts `billing_policy` and then ignores it. A successful count therefore says nothing about whether the request can be billed to the customer.